A data analyst has been asked to feed Zoom Phone statistics into an internal reporting tool and wants to know where in the API those figures live. The Dashboard tag is the place to look. A tag is a group of related operations, and Dashboard is one of 47 in the Zoom Phone API inventory kept in `skills/rest-api/references/phone.md`, a file of the partner-built Zoom plugin in Anthropic's knowledge-work-plugins repository.

Dashboard has 11 operations. Every one is a GET request, and every path starts with `/phone/metrics/`. They cover call logs, call QoS (quality of service), past call metrics, location tracking and emergency services. Some examples:

```
GET /phone/metrics/call_logs
GET /phone/metrics/call_logs/{callId}/qos
GET /phone/metrics/past_calls
GET /phone/metrics/location_tracking
```

The word "dashboard" does not appear in the paths, so the analyst should search for `metrics` instead.